# Keeping the AI Governance Practice Profile current: questions and answers

**What is this file?**
It is a dated Markdown document titled "AI Governance Practice Profile". Claude writes it at the end of the cold-start-interview skill, part of the AI Governance plugin (`ai-governance-legal`) in Anthropic's claude-for-legal repository.

**Can I change it by hand?**
Yes. Its header says "Edit this file directly." Running `/ai-governance-legal:cold-start-interview --redo` regenerates it.

**Our AI policy was revised. What needs attention?**
The AI policy commitments section, which is extracted from that policy and notes the policy's name or URL and the extraction date. The template gives two options when the policy changes: re-run setup or edit the section. Its fields are prohibited uses, required safeguards, disclosure obligations (what the policy says about disclosing AI use to customers, employees or affected parties), and approved and prohibited vendors or tools.

**How do I see which documents the profile was built from?**
Look at the Seed documents table, which logs where each document is, the date it was reviewed and any notes. It covers the AI/acceptable use policy, a reference impact assessment, a key vendor AI agreement, the model inventory and the allowlist/blocklist.

**Should I list every AI law under regulatory footprint?**
No. That field in the Company profile section is limited to what actually applies to the company, whether the EU AI Act, Colorado, BIPA, sector-specific rules or contractual requirements only.

**Where do pending regulatory issues and public pledges go?**
Both belong in the Company profile section too. One field holds open regulatory matters. Another holds external commitments, which covers voluntary commitments, public AI principles and transparency reports. Either field can read "none".